**Q: I'm building a little chat loop in Python with the Agent SDK, and I want Claude to remember what I said three messages ago. How should I structure it?**

Use a single `ClaudeSDKClient` and leave it connected for the whole conversation. Because every turn goes through the same session, Claude keeps the earlier messages. Create the client, connect once, send each message with `query()`, and disconnect at the end. Run this inside an `async def` launched with `asyncio.run()`:

```python
from claude_agent_sdk import ClaudeSDKClient, ClaudeAgentOptions

client = ClaudeSDKClient(ClaudeAgentOptions())
await client.connect()
while True:
    user_input = input("You: ")
    if user_input.lower() == "exit":
        break
    await client.query(user_input)
    async for message in client.receive_response():
        print(message)
await client.disconnect()
```